A tool-rental chain has dozens of Claude API secrets across its booking bot, damage-note summarizer and test scripts. The organization admin wants a nightly script that inventories them, and she wonders whether its output file would fill up with usable credentials.

The Admin API, which manages an organization on Claude Platform, has endpoints for admins who automate key management. Two of them are List API Keys and Retrieve API Key. For a key's secret, they return a partly hidden hint and never the secret itself, so the inventory holds hints only.

The script can also record each key's `status`: `"inactive"` for a disabled key, `"active"` for a re-enabled one, and `"archived"` for a deleted key, which still appears in List API Keys. Requests to the Admin API must leave out the `anthropic-workspace-id` header, because the Admin API refuses it.